On Friday evening a retired teacher asked Claude for a copy of the chats in which she had researched her family history. She saw the email arrive and left it for Monday, when the link no longer worked. The download link for a Claude data export expires 24 hours after it is created. It may also work only once, so the file should be downloaded right away.

She can get a new link by repeating the export process: on the Claude web app or Claude Desktop, she goes to Settings > Privacy, clicks "Export data" again, and downloads the file as soon as the new email comes, signed in to her account. One case is different. A link emailed because a personal account closed comes from an export that cannot be repeated.